A vendor of help-desk software deploys its Claude integration on whichever cloud each customer prefers. The engineering manager wants one tracing standard across deployments and needs to know where it is production-ready before writing the rollout plan.

OpenTelemetry tracing, which records each request as a trace made of steps called spans, has stable status on seven platforms:

- Claude API
- Amazon Bedrock
- Amazon Bedrock (bedrock-runtime)
- Claude Platform on AWS
- Claude Models on Google Cloud (Anthropic managed)
- Claude Models on Google Cloud (Google managed)
- Microsoft Foundry

That status describes the feature overall, which includes SDK tracing and API tracing. API tracing is narrower: it is supported only on the Claude API, Claude Platform on AWS, and Claude Models on Google Cloud (Anthropic managed). The plan should count on API-only data, such as server tool activity and each model run within a request, on those three alone.